Picture a user pressing stop halfway through a reply, causing the application to send `user.interrupt` to a Claude Managed Agents session. Partial text from a live preview is already on screen, and the buffered `agent.message` that would normally replace it may never be delivered. An error during the turn can have the same effect. A client that ends previews only on the buffered message would leave this one open. The event that still arrives in both cases, and the cue to close whatever has not been reconciled, is `span.model_request_end`.